Twenty model IDs are available for direct prompting of Claude. Two carry a date suffix: `claude-haiku-4-5-20251001` and `claude-opus-4-5-20251101`. The other 4.x IDs are `claude-opus-4-6`, `claude-opus-4-7`, `claude-opus-4-8` and `claude-sonnet-4-6`. The 5.x IDs are `claude-opus-5`, `claude-opus-5-5`, `claude-opus-5-6`, `claude-sonnet-5`, `claude-sonnet-5-5`, `claude-sonnet-5-6`, `claude-haiku-5-5`, `claude-fable-5`, `claude-fable-5-1`, `claude-fable-5-2`, `claude-mythos-5`, `claude-mythos-5-1` and `claude-mythos-5-2`. The remaining ID is `claude-mythos-preview`. Together they make up the list of models that the Messages API supports.